**Q: My MCP server runs on my own laptop, and Claude Code connects to it fine with our HIPAA setup. Since it's local, it's covered?**

Running locally doesn't make it covered. A local MCP server, one that a member configures on their own computer to connect Claude to other tools, falls outside the Business Associate Agreement (BAA). Keep protected health information (PHI) out of it.

It connects because, in a Claude Enterprise organization with the HIPAA configuration applied to Claude Code (local mode) and Cowork (local mode), local MCP servers are available without any action from an Owner. Managed settings or the Claude Desktop policy can turn them off. Owners should tell members to keep PHI out of every feature that is available but not covered, including this one.